# Choosing an authentication approach for Claude Desktop on 3P with Microsoft Foundry

Deploying Claude Desktop on 3P (third-party) with Microsoft Foundry asks an IT administrator to set up Microsoft Foundry, configure the app to use Claude models there, and decide how the app authenticates. Three approaches are available, and the following questions separate them.

**Is this a proof of concept or a single team?** An API key, set as `inferenceFoundryApiKey`, is the simplest start. The trade-off is that the key is a long-lived secret distributed in the managed profile and shared by everyone who receives it, so there is no per-user identity.

**Is this a broad rollout where each user needs their own identity?** In-app Entra ID sign-in fits. It is configured with three keys:

- `inferenceFoundryTenantId`
- `inferenceFoundryClientId`
- `inferenceFoundryAuthFlow`

Users sign in inside the app with their Entra ID account, by way of a device code, the system browser, or the OS identity broker (the operating system's native Microsoft identity broker).

**Does the organization already have tooling that obtains a Microsoft Foundry credential?** A credential helper, set as `inferenceCredentialHelper`, reuses it. The helper is an executable that prints the credential to stdout at runtime. Per-user identity is not guaranteed by this approach; it depends on what the helper obtains.

The choice also determines which permissions the administrator needs. The Azure setup is completed once per Azure subscription and calls for permission to create resources. In-app sign-in adds a second requirement, permission to register an application in Microsoft Entra ID.